The in-house counsel at a furniture importer, Tomasz Bielak, is preparing for a dispute with a freight supplier. The signed agreements and invoices sit in shared Google Drive folders, while the back-and-forth about delays lives in his Gmail inbox. He has started downloading items one by one and is sure that he will miss something.

Claude offers integrations that connect it to the tools where discovery documents are stored. Once Tomasz enables the Gmail and Google Drive integrations, Claude can search the relevant materials held there: contracts, amendments, email threads, invoices and other documentation.

With both enabled, he describes the case and asks Claude for what he needs, for instance a timeline of the delays with citations. Files that are kept elsewhere can be uploaded to Claude alongside the connected material.